The Claude Desktop message "This extension isn't signed. Ask your administrator to allow it or install a signed version." appears when a member tries to install an unsigned desktop extension on a computer that requires signatures. Unsigned extensions installed earlier on that computer continue to work. An IT administrator creates the requirement with a device key, a setting delivered by a device management tool that applies to whichever account signs in. The key is `isDesktopExtensionSignatureRequired`, set to `true`.